**The `health` tool in the testdino-manual-runs skill**

`health` is the TestDino tool that opens the preferred flow of `testdino-manual-runs`, the TestDino plugin's skill for managing manual test execution runs. The skill's first step reads: "Call `health` if `projectId` is not known." The call is conditional, so it applies only when Claude lacks the project's identifier. According to the TestDino plugin's README, calling `health` should return the user's identity, the connector scope and the `projectId` values available for follow-up prompts.